A hobby photographer has written a small program that lets Claude sort the pictures on her laptop, and she wants friends to install it. She assumes the package format will let her declare that it may touch only one folder.

It will not. She is packaging an MCPB bundle, a local stdio MCP server shipped with its runtime so users can install it without Node or Python. The `local-security.md` reference of the `build-mcpb` skill, part of the `mcp-server-dev` plugin in Anthropic's `anthropics/claude-plugins-official` GitHub repository, covers hardening for such servers and opens with: "MCPB provides no sandbox." The manifest has no `permissions` block, and the platform enforces neither filesystem scoping nor a network allowlist. Any limit to her photo folder has to be written into the server's own code.